**`status.claude.com` in Claude Code's retry display**

`status.claude.com` is the address Claude Code points to when a request on the Anthropic API is being retried after a 529 overload. It appears on the line below the retry countdown, and only once the error reason has been revealed. On other configurations, that line gives the provider or gateway host named in the message. As of Claude Code v2.1.198, the tip that the spinner usually shows is suppressed while retries are running.